For `user.interrupt`, the Claude Managed Agents event stream normally shows two stages. The event first appears queued, with `processed_at` set to `null`, and later appears processed, with an ISO 8601 timestamp in that field. One condition removes both stages. When the session is paused at its budget, the interrupt is accepted and ignored, and the stream never carries it in either form. A client sends the event like this in TypeScript:

```ts
await client.beta.sessions.events.send(session.id, {
  events: [{ type: 'user.interrupt' }],
})
```